# Decision guide: choosing a priority label for an MCP SDK issue

Maintainers of a Model Context Protocol (MCP) SDK repository have four priority labels available under the SDK tier rules: `P0`, `P1`, `P2` and `P3`. The questions below lead to the right one.

**Is the issue actionable?** A priority label is applied only if it is. When the answer is no, leave the priority off.

**Is it critical?** Choose `P0` for a core functionality failure or a high-severity security issue. This label has a deadline attached, because a "critical bug" in the tier requirements means a `P0` issue. A Tier 1 (fully supported) SDK must resolve one within 7 days and a Tier 2 (actively maintained, working toward full support) SDK within two weeks. Tier 3 (experimental) SDKs have no such requirement. The time is measured from the `P0` label to the closing of the issue.

**Is it a significant bug that affects many users?** That description belongs to `P1`.

**Is it a moderate issue, or a feature request with real value?** Both belong under `P2`. A priority label therefore does not imply a defect, since valuable feature requests are named in the definition of this level.

**Is it a nice-to-have or a rare edge case?** Use `P3`.

| What the actionable issue is | Label |
| - | - |
| Core functionality failure or high-severity security issue | `P0` |
| Significant bug with many users affected | `P1` |
| Moderate issue or valuable feature request | `P2` |
| Nice-to-have or rare edge case | `P3` |